An `iss` of `https://sts.windows.net/<TENANT_ID>/`, an `aud` holding the identifier URI that was requested as `resource` (such as `api://<APP_ID>`), and a client ID under `appid` rather than `azp` all describe the same kind of Microsoft Entra token. To exchange it for Claude API access through Workload Identity Federation, register that issuer URL, copy that `aud` into the federation rule, avoid matching on `azp`, and pick **v1 (sts.windows.net)** under **Token issuer** in the **Connect workload** wizard. Matches on `oid`, `sub` or `tid` need no edits. These four adjustments are what separates v1.0 tokens from v2.0 tokens.